**`reminder_stripped` and its append-only replacement**

`reminder_stripped`, `history_block_stripped` and `block_inserted` are Claude API preserved thinking patterns for a per-turn text block injected into a user turn and removed on the next request, or added after the fact. The replacement is a turn-scoped system message, marked `clear_at: "next_user_message"` (beta), appended after the tool results. Without the beta, a text block placed after the `tool_result` blocks does the job. Every copy stays where it was sent. On Claude Sonnet 5.5, neither form should be sent after every tool result.